**Token and ownership checks when a host cannot start a meeting**

Both things to examine when a React Native app fails to start a Zoom meeting involve the ZAK, the token supplied as `zoomAccessToken`. The token has to be there and must not have expired, and the host account and meeting ownership have to agree with the ZAK's context. These are the two checks that the Zoom plugin for Claude, in the anthropics/knowledge-work-plugins repository, lists in its Meeting SDK troubleshooting guide for a failing `startMeeting` call.